`ANTHROPIC_IDENTITY_TOKEN` and `ANTHROPIC_IDENTITY_TOKEN_FILE` are the two ways to hand the Anthropic SDK an identity provider's JWT for Workload Identity Federation: the first holds the literal token and the second holds a file path. One of them is required when no profile is active, together with `ANTHROPIC_FEDERATION_RULE_ID` and `ANTHROPIC_ORGANIZATION_ID`. Leave any of the three unset and the SDK reports missing credentials without exchanging. Either set all three or configure a profile.

```bash
export ANTHROPIC_FEDERATION_RULE_ID="fdrl_..."
export ANTHROPIC_ORGANIZATION_ID="<organization UUID>"
export ANTHROPIC_IDENTITY_TOKEN_FILE="/var/run/secrets/anthropic.com/token"
```